**Reference sheet: what the frontend-design skill asks for and rules out**

The frontend-design skill is a SKILL.md instruction file that Anthropic published as an example in its November 19, 2025 article on creating Skills. Its aesthetics guidelines give Claude direction in five areas.

- **Typography.** Claude should avoid generic fonts like Arial and Inter and pair a distinctive display font with a refined body font.
- **Color and theme.** CSS variables keep the design consistent. The skill holds that dominant colors with sharp accents outperform timid, evenly distributed palettes.
- **Motion.** CSS-only solutions take priority for HTML, and the Motion library is the choice for React when it is available. One well-orchestrated page load with staggered reveals, using `animation-delay`, is said to create more delight than scattered micro-interactions. Scroll-triggering and hover states should surprise.
- **Spatial composition.** Layouts should be unexpected, using asymmetry, overlap, diagonal flow and grid-breaking elements, with either generous negative space or controlled density.
- **Backgrounds and visual details.** The aim is atmosphere and depth instead of a default solid color. The listed forms are gradient meshes, noise textures, geometric patterns, layered transparencies, dramatic shadows, decorative borders, custom cursors and grain overlays.

A separate instruction names what Claude must never use: generic AI-generated aesthetics. These include overused font families (Inter, Roboto, Arial and system fonts), clichéd color schemes (particularly purple gradients on white backgrounds), predictable layouts and component patterns, and cookie-cutter design that lacks context-specific character.

One rule applies across outputs and not only within a single design. Claude is told to vary between light and dark themes, fonts and aesthetics, and never to converge on common choices across generations. Space Grotesk is the skill's example of such a choice.